**A tool result that your client never sent**

A custom tool result may turn up on a Claude Managed Agents (beta) stream although your code sent nothing. In sessions with async tools, the agent continues working and calls tools from scripts of its own. One of those scripts can send the result, or the server can write it upon closing the call, for example at an interrupt. Every one of these uses the event type that clients also send, `user.custom_tool_result`, so clients shouldn't treat each occurrence as their own.